Marco has just cloned Anthropic's `anthropics/agent-sdk-workshop` repository on his laptop during a lunch break. He changed into the `01-guided-demo` folder, saw several Python files, and is not sure which one to launch or what to do after it finishes.

The guided demo of the Agent SDK workshop is started from the root of the repository, so Marco should go back up a level and run:

```
./workshop demo
```

From there the work follows a four-step loop. He runs the command, reads the output, opens `config.py` and flips the next switch, and then repeats. Each pass runs the same agent on the same task, a company briefing, and four runs cover the whole demo.